**`DISABLE_AUTOUPDATER` and the Enterprise Admin Console**

`DISABLE_AUTOUPDATER` stops plugin updates in local Code sessions when it is deployed in Claude Code's managed settings, but those managed settings have a cost for some Claude Desktop on third-party (3P) organizations. If the organization uses the Enterprise Admin Console and lets developers sign in from Claude Code, they make Claude Code in the terminal and in VS Code ignore the console settings on the device. Such an organization uses `disableAutoUpdates`, `disableNonessentialTelemetry` or `userPluginMarketplacesEnabled` instead, or follows the procedure for keeping managed settings beside the console.